**Avoiding a silent null when a PHP response has no text block**

*Senior dev, picky about error paths. When I read Claude's raw-schema reply with the PHP SDK, I want an exception if the text block is absent. Is there a compact idiom?*

Combine `array_find()` with `?? throw`. A structured outputs reply arrives as JSON text inside a content block, so search `$message->content` for an instance of `\Anthropic\Messages\TextBlock` and throw when there is none.

```php
$textBlock = array_find($message->content, static fn ($block): bool => $block instanceof \Anthropic\Messages\TextBlock)
    ?? throw new \RuntimeException('Expected a text block in the response.');
$contact = json_decode($textBlock->text, associative: true);
```

If no text block exists, the code fails loudly with a `\RuntimeException` and never reaches the decoding step. Otherwise, `json_decode()` with `associative: true` gives you the fields as a PHP array.